**Q: Set `max_content_tokens` on `web_fetch` in Claude Managed Agents, then the agent fetched a long PDF and the limit did nothing. Bug?**

That is the expected behavior. `max_content_tokens` caps the fetched text content that enters the agent's context, and binary content such as PDFs is not capped by it. The value is a positive integer, set on the `web_fetch` entry in the `configs` array of `agent_toolset_20260401`:

```json
{
  "type": "web_fetch",
  "name": "web_fetch",
  "enabled": true,
  "max_content_tokens": 20000
}
```

With this entry, text brought in by a fetch is held to 20000 tokens, while a fetched PDF falls outside the cap. The setting applies to `web_fetch` only, so it has no role on the `web_search` entry.